**Q: Plotting input tokens per turn for my Claude API agent, with clearing and compaction both on. How do I tell which one caused a drop?**

Look at the size and pattern of the drop. Tool-result clearing appears as a step-down on the turn where old tool results were removed, and in longer sessions that step can repeat as context climbs back over the trigger, the token threshold that sets it off. Compaction produces a larger drop each time it fires, because its summary replaces an entire run of turns, whereas clearing removes only the tool results inside those turns. Both are beta context edits (`clear_tool_uses_20250919` and `compact_20260112`). The plot shows what a setting changes; which feature fits your workload depends on what the agent needs to do.